**Two reasons a fallback entry doesn't qualify**

A model named as a stand-in for a refused Claude request can fail to qualify in two ways. It may be missing from the permitted fallback models of the model you first requested, which is the only list consulted no matter which entry precedes it. Or it may be on that list while you lack access to it, which counts the same as not being permitted. Both checks apply to every entry of a `fallbacks` list.